Pinning tested versions and keeping an internal compatibility matrix is the recommended way to handle drift between documentation and packages when building with the Zoom Video SDK in Flutter. The reasons given are that helpers, enums and errors in the very large API reference are highly sensitive to version, and that package versions and setup patterns in some docs may trail the current wrappers. Both the observations and the advice belong to the Flutter troubleshooting notes in the Video SDK skill of the partner-built Zoom plugin (anthropics/knowledge-work-plugins).